# Code review: "Point the Claude Tag channel at the new Slack IDs"

**Context:** The pull request edits one thing, the `slack` argument (Slack's workspace and channel IDs) of an `anthropic_beta_claude_tag_slack_channel` resource in Anthropic's Terraform provider. Claude Tag's API is in beta for Claude Enterprise organizations. The channel was imported into Terraform, the block doesn't mention `deletion_protection`, and the author reports that the plan fails.

**Comment 1: the failure is expected.** Deletion protection defaults to on, and importing a channel doesn't change that. A change to `slack` destroys the channel resource, just as `terraform destroy` or deleting the block would. With protection `true`, the plan fails for each of the three.

**Comment 2: this is a replacement, not an edit.** Once protection is off, the apply removes the old channel from Claude Tag, and nobody can reverse that. The new channel is affected too: if it's already set up, any of `enabled`, `instructions`, `model`, `environment_id` or `guest_policy` missing from the block gets cleared, as on any first apply.

**Comment 3: list what would be lost.** The new channel starts without the old one's sessions and memory, and without configuration that is invisible to Terraform, its plugin list for example. Please inspect the old channel in claude.ai before applying, and export whichever transcripts you have to keep. Look for them under the channel's agent ID, which is how they name it.

**Comment 4: confirm the intent.** If the old channel should survive, release it with a `removed` block or `terraform state rm` instead. Deletion protection doesn't stop either one.